Hash tags, written as `{...}` around part of a Redis key, are needed when the Claude Agent SDK for Python's Redis reference session store (`RedisSessionStore`) runs on Redis Cluster. Keys that share the same `{project_key}:{session_id}` prefix should hash to the same slot, and wrapping them in `{...}` hash tags is how to arrange that. The advice is specific to Cluster deployments and is one of the checks to make before putting this reference adapter into production.